An in-house counsel has just inherited a colleague's caseload in LawY. Before changing anything, she wants to see which matters are there, find the relevant papers and read them, all from Claude.

The LawY plugin in the Claude marketplace has tools for each step, supplied by the LawY MCP server. Four of them list or search, and two of them read.

For listing, there are list_granted_matters, list_granted_folders and list_granted_documents, which name matters, folders and documents in turn. For searching, there is search_granted_documents. The LawY listing says document content is indexed for both keyword and meaning-based search.

Once she has found a document, the reading tools are read_document_text and read_original_document. Those six tools, out of the server's 11, cover her first pass through the caseload.